**Q: Going the manual route for MCP tunnels on Kubernetes. Will the Helm chart still create the tunnel for me?**

It won't. Manual provisioning of the Anthropic Helm chart for MCP tunnels (research preview on Claude Platform) always begins with a tunnel created in the Claude Console, and you need that tunnel's token and its tunnel domain. Automatic tunnel creation belongs to programmatic access, where the setup hook authenticates through Workload Identity Federation.

On the manual path, these jobs are yours:

- Get the tunnel token from the Console.
- Generate a CA and a server certificate, using `openssl` 1.1.1 or later.
- Register the CA in the Console.
- Supply the credentials to the cluster as Kubernetes Secrets.

Programmatic access is the recommended option and automates those steps.